Imagine a turn in which Claude asks for a quick search and a test run that lasts several minutes. If the application returns ordinary results on the Claude Messages API, Claude can't see the search output early: it gets no tool result from that turn before the test run, the slowest call, is done. The feature that removes this stall is async tools, in which the long call is marked as running immediately and its outcome is sent later.